List Plugin Shares (`GET /v1/organizations/plugins/{plugin_id}/shares`), part of the Claude API's Plugins API for Claude Enterprise organizations, accepts two kinds of credential. One is an Admin API key that has either the `read:plugins` scope or the `read:org_audit` scope. The other is a Compliance Access Key with the `read:compliance_org_data` scope. The endpoint accepts `read:compliance_org_data` only while the Compliance API is enabled.